**Q: Does `claude plugin validate` allow `$schema` in my plugin files, or do I have to leave it out?**

You can keep it on Claude Code 2.1.120 or later. That release (April 28, 2026) widened what `claude plugin validate` accepts, and the accepted fields differ by file:

- In `marketplace.json`, the validator began accepting `$schema`, `version`, and `description` at the top level.
- In `plugin.json`, it began accepting `$schema`.

So a marketplace file can carry all three fields at its top level, while the change for a plugin's own `plugin.json` covered `$schema` only. If the validator objects to these fields, run `claude --version` to see whether your installation predates 2.1.120.